An engineering manager has heard that her team can "chat with Claude in the editor" and assumes it amounts to a question box. She needs to know whether it covers real daily work: checking changes, juggling several tasks, and reaching other tools.

The Claude Code extension for VS Code does all three, and its main features fall into five groups:

- **Chat**: point Claude at files, switch models, and work with its responses.
- **Edit control**: approve each edit, review a plan first, or undo changes.
- **Sessions and background tasks**: run conversations side by side and resume past ones.
- **Other tools**: add MCP servers and plugins, or let Claude use Chrome.
- **Accounts and usage**: switch accounts, use a provider, and see usage.

A developer on her team could, for example, review a plan in one conversation while another is open beside it.